**Claude Sheets and HIPAA-ready configurations**

Claude Sheets is a beta product, and it isn't yet available to organizations with HIPAA-ready configurations. It is the spreadsheet built into Claude, where a person, their team, and Claude edit trackers, budgets, plans, and models in the same cells. The beta is offered on Pro, Max, Ultra, Team, and Enterprise plans, but an organization with a HIPAA-ready configuration is excluded for now.